In-meeting event handling is the fifth step in the Android Lifecycle Workflow of the Zoom plugin, a partner-built Claude plugin for Zoom integrations in Anthropic's knowledge-work-plugins repository. For an Android app on the Zoom Meeting SDK, the step covers audio, video, chat, share, BO (the workflow's own abbreviation) and recording, where those are enabled. The sixth and last step follows it: leaving or ending the meeting, then release and cleanup.